The sample judge system prompt in the anthropics/k12-teacher-skills evals README, written for an LLM that scores lesson-plan documents against a rubric, defines a pass as a criterion that is clearly and fully met. A fail is a criterion that is absent, incomplete or only partially met. The prompt also fixes the output format:

```
Respond ONLY with a valid JSON array — no preamble, no markdown fences, no
trailing text. Each element: {"id": "...", "pass": true|false,
"explanation": "one sentence"}.
```